**How the gateway addresses Claude Platform on AWS**

Each request from a Claude apps gateway to Claude Platform on AWS carries a workspace header that the platform insists on, so `workspace_id` can't be omitted. The destination, `https://aws-external-anthropic.<region>.api.aws`, is built from the equally mandatory `region`, whose value may contain only lowercase letters, digits and hyphens. To state the address yourself, supply it as below.

```yaml
base_url: https://aws-external-anthropic.us-east-1.api.aws
```

All three fields sit on an upstream with `provider: anthropicAws`, available from Claude Code v2.1.198.